Retrieving a user's Zoom Phone call records involves several APIs. Logs come from Get user's call logs, Sync user's call logs and Get call log details. History comes from Sync user's call history and Get call history detail. Two more, Get call element and Get User AI Call Summary Detail, round out the group. The partner-built Zoom plugin in anthropics/knowledge-work-plugins lists all seven, in its Classic OAuth Scopes reference, under the classic OAuth scope (named permission) `phone:read`.